# Design note: a status line for an agent on Amazon Bedrock (bedrock-runtime)

**Goal.** Our agent, running Claude, makes long series of tool calls, and users want to know which step it is on.

**Options considered.** Thinking titles supply a status line while Claude thinks, but our silent periods are runs of tool calls. A summary of the thinking is the option for showing reasoning, which our interface deliberately omits. Progress updates, the short notes Claude writes between tool calls, match what we want.

**Decision.** Set `thinking.display` to `"updates"` on our Messages API requests and render every thinking block that contains text. The setting is in beta. On bedrock-runtime the beta name, `thinking-display-updates-2026-08-18`, goes into the body's `anthropic_beta` array. The two relevant fields of the body are:

```json
{
  "anthropic_beta": ["thinking-display-updates-2026-08-18"],
  "thinking": {"type": "adaptive", "display": "updates"}
}
```

**Portability.** The feature is also in beta on the Claude API, Amazon Bedrock, Claude Platform on AWS, Claude Models on Google Cloud (Anthropic managed and Google managed alike) and Microsoft Foundry. A later move to one of these would keep the feature available, still as a beta.

**Data retention.** For reference, the feature is eligible for zero data retention (ZDR), subject to restrictions for Covered Models.

**When to revisit.** If users later ask to see the reasoning, we switch to showing the thinking summary. If the long waits turn out to happen during thinking, we look again at thinking titles.